An IT lead at a regional logistics company is drawing a diagram of where each tool does its computing, and he has left a question mark beside Claude's task work. His company is on an Enterprise plan, so the answer for Cowork has two parts, because Team and Enterprise plans offer two places for a session to run.

A session in the cloud runs the task on Anthropic's infrastructure rather than on the member's own machine. A local session keeps Claude's work on the user's computer, and any code it runs goes inside an isolated virtual machine there. On the diagram, he draws one box for Anthropic's infrastructure and another for each employee's computer, with the virtual machine nested inside the second.